With `always_ask` as a tool's permission policy, a Claude Managed Agents session stops at each call to that tool. It emits `session.status_idle` with `stop_reason.type` equal to `requires_action`, then stays paused until your client sends a `user.tool_confirmation` event. MCP toolsets, which expose the tools of connected MCP servers, have this policy by default. Async tools are an exception to the usual signal: only the call asking for confirmation waits, and `session.status_idle` might not come.

```json
"permission_policy": { "type": "always_ask" }
```